**I've shipped several React Native apps and usually drive state from event listeners. Can I design my Zoom Meeting SDK integration the same way on both platforms?**

The Zoom plugin, a partner-built Claude plugin in anthropics/knowledge-work-plugins, points you toward another design. Its native bridge notes say that the Meeting SDK React Native wrapper currently behaves as a command-based API with limited cross-platform event exposure. In other words, you issue commands such as `joinMeeting` or `startMeeting` and get results back. On Android, the bridge's event emitter list is currently empty. The notes' advice is direct: "Build app-level state handling around command results and native UI transitions." Command results are numeric codes on Android and resolved or rejected promises on iOS.